Loops, filters and branches are the ordinary way for a program to handle data, and Claude can apply them to tool results too. For example, it can write code that calls a ticket-lookup tool as a function for each ID in a list, keeps the open tickets and branches on their priority. Such a script runs inside the code execution container. The Claude API calls this way of composing tool calls programmatic tool calling, abbreviated PTC.